**Q: Aren't "usage limit" and "length limit" two names for the same cap in Claude?**

They're separate limits that measure different things. A usage limit controls how much you can use Claude across all of your conversations, so it's about quantity over time. On paid plans it takes the form of a session limit that resets every five hours (verified Ultra accounts don't have this one) and weekly limits.

A length limit controls how long any single conversation can become. It concerns the depth and complexity of one chat and relates to the context window, the amount of information Claude can work with in that chat.